**Q: The Claude Models API shows `between_tools` as supported for the model I'm using. Could my 'between_tools' request still fail?**

It could. The `between_tools` key in the Claude Models API's `ThinkingTypes` object answers one narrow question: whether the model accepts thinking type 'between_tools', which turns thinking off and returns any short progress updates between tool calls as thinking blocks. The key is false exactly when a request sending that type gets a 400 from that model.

A true value does not guarantee that the whole request goes through. A request that sends 'between_tools' can still be rejected for another reason, such as an effort level that the model does not allow with thinking off.